**Limits of turning off Start new tasks in "Automatically approve" mode**

**Start new tasks in "Automatically approve" mode** is a Claude Team and Enterprise setting, for organizations where **Chat** and **Cowork** are separate options, that decides whether new chats and tasks can start in the mode where Claude doesn't stop to ask about each step. Turning it off in **Organization settings > Capabilities** has two gaps. It doesn't affect scheduled Cowork tasks, and it doesn't affect members who have already picked a mode.